**`workflow_run.created` and `workflow_run.status_ended` in a run-following loop**

These events bound the life of a dynamic workflow run in Claude Managed Agents (beta). A client opens the event stream first, sends the `user.message` second, and tracks each run between the two events. A `workflow_run.error` is not the end of a run. In Python, where `task` is the request text:

```python
open_runs: set[str] = set()
with client.beta.sessions.events.stream(session.id) as stream:
    client.beta.sessions.events.send(
        session.id,
        events=[{"type": "user.message", "content": [{"type": "text", "text": task}]}],
    )
    for event in stream:
        match event.type:
            case "workflow_run.created":
                open_runs.add(event.workflow_run_id)
            case "workflow_run.status_ended":
                open_runs.discard(event.workflow_run_id)
```